**We run an immigration clinic, so agency material matters a lot to us. Does the `research-start` roadmap cover it?**

It does. The roadmap built by the `research-start` skill in Anthropic's legal-clinic plugin includes regulatory and administrative sources where they apply, and the skill singles out immigration as the main case. It lists agency regulations in the CFR, along with agency guidance or policy manuals, which the skill notes are often more current than regulations. For immigration specifically, it names the USCIS Policy Manual and BIA precedent decisions. Like the rest of the roadmap, these are unverified leads for the student to run down.